A recipe app's cost script treats a blank workspace value as "the default one" and files it under general overhead. After an upgrade to newer reporting endpoints, the overhead line is empty and an unlabeled ID has appeared.

The blank came from the legacy Usage and Cost API, which returned `workspace_id: null` for the default workspace. In the Usage and Cost Analytics API (beta), a Claude Console organization's default workspace has its own `wrkspc_` ID, like every other workspace, and its rows carry that ID in `workspace_id`.

The script should store that ID and map it to overhead. The same ID works as a filter: passing it in `workspace_ids[]` on `GET /v1/organizations/analytics/cost` or `GET /v1/organizations/analytics/usage` returns only default-workspace rows. This applies to Claude Console organizations, since Claude Enterprise organizations get `null` for `workspace_id`.